Claude has no view of which files a Bash command actually delivered when it uses the code execution tool on the Claude API, because the `content` list of `file_id` entries goes to your application and not to Claude. The tool description does tell Claude to copy shared files into `$OUTPUT_DIR`, the directory captured when each command ends. If a missing file would break your workflow, ask for the copy and a directory listing together, so that the printed listing serves as confirmation. The pattern chains `cp` with `ls` in the same command:

```bash
python /tmp/make_report.py && cp /tmp/report.pdf "$OUTPUT_DIR/" && ls "$OUTPUT_DIR"
```